**Chats, uploads and instructions that come along**

For weeks, a product researcher named Mei has put off joining her company's Claude workspace fully. She expects to re-upload every interview transcript, retype her standing preferences for Claude, and reselect the Drive folders her project pulls from.

Migrating her personal Claude account to the Team or Enterprise organization carries these over. The move includes chats, artifacts within chats, uploaded files and attachments, her instructions for Claude, and project sync configurations, meaning which Drive folders and repositories a project syncs. Connections to apps and services are turned off in the move, so she reconnects those from the organization account.

One exception concerns size. Chats that are too large to move are left behind. The last screen before she confirms says how many there are, and her other chats still move. Exporting her data beforehand keeps a copy of her chats.